**I never know what I want to eat. If I add Zomato to Claude, does it help me pick a place, or do I have to arrive with a restaurant already in mind?**

You don't need to have a restaurant chosen beforehand. Zomato's listing in the Claude marketplace says that the Zomato MCP server, the integration that connects Claude to Zomato, lets you discover restaurants near you based on your taste. From there, the listing says, you can browse menus that show up-to-date pricing and ratings, so cost and rating are visible as you decide. It also claims that you can build your cart in seconds. Discovery, menu browsing and cart building are all capabilities that the listing attributes to the server.